**Q: I'm new to Claude for M365 and I like to multitask. Can I keep typing in other cells or kick off a data refresh while Claude updates my workbook?**

Hold off until each step finishes. While Claude for M365 works, do not click, type, edit, run macros, or start a data refresh. Office runs one step at a time, and other actions can stall while it is busy. If a refresh is already running, either wait for it or stop it with Esc or Stop Refresh. Office may also ask whether to keep running the add-in. When it does, choose to continue.